**A marathon story session ends mid-scene**

Players of an interactive fiction game can keep one adventure going for hours, and the app resends the whole story each turn. The game was written for Claude Sonnet 4. After the move to Claude Sonnet 5.6, a very long session cuts off partway through a scene, and the code that checks why a response ended falls into its "unexpected" branch.

A stop reason is the value that says why Claude stopped generating. When a response fills the context window, Claude Sonnet 5.6 stops with `model_context_window_exceeded`. Code migrating from Claude Sonnet 4 needs that value added to its stop-reason handling.

The developer adds a branch for `model_context_window_exceeded` next to the existing one for `end_turn`. What the branch does is the game's decision; this one tells the player that the adventure has grown too long and offers a new chapter.